A script that needs to attribute Claude Managed Agents (beta) usage to individual sessions, or to the agents behind them, can get that breakdown from an API. For a per-session view, group the results by `session_id`; for a per-agent view, group them by `agent_id`. The API that offers both groupings is the Usage and Cost Analytics API.